**Telling corrective action from containment**

Quarantining parts or re-inspecting them breaks no link in the chain that caused a defect, so neither qualifies as corrective action. An action like that has two possible homes in the 8D report: section D3 when it is containment, or outside D5 under the label "improvement, not corrective action". Whatever remains in D5 must state, on its own line, which link of the D4 causal chain it breaks. The test is set by root-cause-capa, the skill in Anthropic's Claude for Manufacturing plugin that drafts the 8D.